**Creation and deletion tools in the Millentic connector**

The Millentic connector for Claude lists a group of tools that create resources and a group that delete them. Its creation tools include these eight:

```
create_agent
create_automation
create_dashboard
create_form
create_interface
create_model
create_report
create_workspace
```

Among its deletion tools are these seven:

```
delete_agent
delete_automation
delete_dashboard
delete_form
delete_interface
delete_model
delete_report
```

Both groups appear in the tool list shown on the Millentic page of the Claude marketplace.